Tomás, an engineering manager, is asked by a team member for time to take part in smaller Model Context Protocol (MCP) community circles. He wants to know what such circles are for before he agrees.

These circles are MCP's Working Groups and Interest Groups, and SEP-1302, a proposal created on 2025-08-05, states two purposes for them. First, they provide high-signal spaces for discussion, so that people opting into notifications and meetings find most content relevant, can contribute their experience and can learn from others. Second, they create norms, expectations and single points of involved leadership for collaborative progress toward concrete deliverables that help evolve MCP.

The proposal also meant the structure as a foundation for cross-group initiatives, such as maintaining a calendar of live meetings. SEP-1302 is Final, so it records the accepted design without later changes.